Before recommending an add-on to her colleagues, a research librarian at a policy institute likes to know exactly what comes in the package. She is looking at one that connects Claude to a collection of published charts and articles, and she wants to write down its components and what each does.

Her list for the Our World in Data plugin in the Claude marketplace has a single entry. Under "What's included", the plugin shows one item, a skill named `owid`. That one skill carries the plugin's described abilities: it searches the charts, explorers and articles that Our World in Data has published, it fetches their underlying data and metadata, it embeds charts, and it cites the original sources.

In her note to colleagues, the librarian can record the skill name `owid`, those four functions, and the plugin's address, claude.com/marketplace/plugins/our-world-in-data.